**Length limits and the permanent slug for a connector listing**

Once a connector is published in the Claude Connectors Directory, the URL slug of its listing page can't change. Text fields have caps of 100 characters for the server name, 200 for the one-liner, and 2,000 for the description, and the author picks between one and five categories. An icon, a support contact, and URLs for documentation and the privacy policy complete the form, which is the developer portal's Listing step.